**`GET /v1/models` and model discovery in Claude for M365**

`GET /v1/models` is the LLM gateway endpoint that the Claude for M365 Office add-ins use to discover available Claude models. It applies to gateways configured with `gateway_api_format: anthropic`. The add-in calls it at sign-in and again each time the pane loads.

```
GET /v1/models
```

Claude for Outlook does not offer the whole list automatically. It offers only those listed models that it supports.